# Line by line: the Python call that flips a Claude Tag allow entry to a block

```python
import anthropic

client = anthropic.Anthropic()

domain = client.beta.organization.claude_tag.bundles.domains.update(
    "apr_01Tk7mWb4XcQ9dF2yLs8Vn3e",
    bundle_id="capp_011CZkZjLP1cWxj5EtMmdgbq",
    match={"ports": None, "methods": None, "path_patterns": None},
    action={"type": "block"},
)

print(domain.action.type)
```

This call uses Anthropic's Python SDK against the Claude Tag API, which is in beta and limited to Claude Enterprise organizations. It edits a domain entry, one of the rules that a Bundle uses to allow or block requests.

**The method.** `domains.update` sits under `client.beta.organization.claude_tag.bundles`. Its one positional argument is the entry ID, recognizable by the `apr_` prefix. The Bundle ID, `match`, and `action` follow as keyword arguments.

**The `action` line.** `{"type": "block"}` replaces `{"type": "allow"}`.

**The `match` line.** Updates are normally partial: you send `match`, `action`, or both, omitted fields stay as they are even inside `match`, and a list that you send takes the place of the stored one. A change of action adds a requirement. In either direction, allow to block or block to allow, the request has to include `ports`, `methods`, and `path_patterns`. Delete the `match` line from this call and the API responds with `400` and no error code.

**The three `None` values.** Sent together with the block action, they give a block entry that applies to every request to the entry's hosts. The hosts themselves aren't in the request, so they are unchanged.

**The `print` line.** The return value is the entry after the update, and `domain.action.type` shows which action it now has.